When leaders or stakeholders need an update that brings together KPIs, risks and action items, Anthropic's Operations plugin offers a skill for producing a polished version of that document. The plugin lives in the GitHub repository anthropics/knowledge-work-plugins, and the skill in question is named status-report. Typing `/status-report` as a slash command starts it.